**Experienced with API tool use, new to desktops. My computer use demo was solid in one common app, then got flaky once I added a second window and a little-known internal utility. Did I break something?**

Not necessarily, because you added two known weak spots at once. Reliability of the Claude computer use tool might be lower in niche applications, and it might also be lower when Claude interacts with multiple applications at the same time. On top of that, Claude might make mistakes or hallucinate when selecting a tool for an action, or take an unexpected action while trying to solve a problem. Anthropic's recommendation for this is on the prompting side: when the task is complex, prompt the model carefully.